**What `drop_block` costs: a billing note for Claude Opus 5.5 applications**

Claude Opus 5.5 is one of the models with preserved thinking on the Claude API. Each `thinking` block it returns carries a `signature` that records the `system` prompt, the `tools` and the messages that came before it. If an application edits any of these and then replays the block, the record no longer matches. Where the API enforces this check, the request fails with a 400 error unless the developer has chosen otherwise.

The alternative is `drop_block`, which is never active until a developer opts in. Under it, the API discards the mismatched block and the request goes through. A team estimating the cost should separate two lines.

*The dropped blocks.* These carry no charge. A thinking block that the check removes is left off the bill.

*The output.* Claude Opus 5.5 cannot read reasoning that was dropped, so it works that reasoning out again, and output tokens can go up as a result. Whatever `drop_block` adds to the bill arrives through this line.

A third cost appears on no invoice. The edit that caused the mismatch is still in the application, and the error that pointed to it is gone. Keeping the default means a failure that everyone can see. Opting in means reasoning that vanishes without notice. For this reason the Claude Fable 5.2 migration guide calls dropping a stopgap, and a cost estimate should present it as a temporary setting that lasts until the edit itself is removed.